An afternoon of searching has turned up nothing for a developer at a cell tower operator. She has a stack of easement agreements with lawyer-approved summaries, and she wants to know where to send them so that Claude itself learns from the examples.

What she is describing is fine-tuning, which means training Claude on a custom dataset so that it adapts to a particular use case. Currently Amazon Bedrock is the only place where it is available, so the training part of her project has to be planned for Bedrock. The AWS launch blog gives additional details: https://aws.amazon.com/blogs/machine-learning/fine-tune-anthropics-claude-3-haiku-in-amazon-bedrock-to-boost-model-accuracy-and-quality/

Her existing material can feed that work. A fine-tuning dataset for legal summarization is built from cases where Claude's summaries were inadequate, and it includes the original legal documents alongside the corrected summaries.